**Q: Teamwork Graph CLI plugin: Jira and Confluence only, right?**

No, it reaches further than those two. The Claude marketplace listing for Atlassian Teamwork Graph CLI says the plugin connects Claude Code to Jira issues, Confluence pages and Bitbucket PRs, and it also names Jira Service Management, Trello, Loom and Goals. The listing then adds "15+ Atlassian products" to that list. A team that keeps its work in Trello or its pull requests in Bitbucket is therefore using products the listing names directly, alongside Jira and Confluence. Third-party sources such as Slack and GitHub are covered too, in addition to the Atlassian products.